Tomás builds a quality-control assistant for a furniture factory. Claude calls a tool on an MCP (Model Context Protocol) server that inspects parts, and he wants the tool's photos to come back alongside its written notes. His Java code currently reads every piece of a tool's output as a string.

Anthropic Java SDK 3.25.0, released 2026-12-18, added images in MCP tool results. To use them, Tomás sends the `mcp-client-2026-11-21` beta header in place of earlier MCP beta headers.

His parsing code needs a change as well. In the beta types, the items of `mcp_tool_result` content became text or image blocks. Code that assumes every item is text has to check each item's type and handle the image blocks separately from the text blocks.